A developer reading the output of a proof run needs to see exactly which claims were added in one round and where each came from. In the math-proof plugin's siege skill, the judge, the sub-agent that plans round r, writes `DIR/round{r}_ledger_block.md` in the run directory DIR. It contains only that round's new lines for the claims ledger, one per line, in these forms:

```
PROVED: one-sentence claim — locator
REFUTED: one-sentence claim — locator
OPEN: one-sentence claim — locator
RETRACT 4: one-sentence reason entry 4 no longer stands
```

The locator is the stem of the result file, for example `round2_q3`. A RETRACT line names the number of the entry that it withdraws. Older entries are not repeated in the block, because its lines are appended verbatim to the ledger, with numbering added for the judge.